Seeing an input, its reference answer and Claude's reply next to one another lets a developer glance over the completions ahead of any scoring. A short Python `print` loop does this once the replies are collected in `outputs`, reading the question and the reference, called the golden answer, from each item in `eval`. This inspection step appears in both the code-graded and human-graded examples of "Building evals", a Claude Cookbook recipe published March 3, 2024. For the open-ended questions it reads:

```python
for output, question in zip(outputs, eval, strict=False):
    print(
        f"Question: {question['question']}\nGolden Answer: {question['golden_answer']}\nOutput: {output}\n"
    )
```